**Design note: a scheduled link status checker**

*Context.* Our app uses Linked billing, a feature of Claude Platform OAuth, which is in beta. Customers can unlink the app whenever they like, and Anthropic doesn't notify us. A scheduled job therefore calls the status check, `GET /v1/user_profiles/{id}`, for each customer's user profile, acting as our operator service account.

*Reading the result.* The job doesn't force every response into "linked" or "unlinked". If `connection_status` is `null`, we record the state as unknown. We do the same if its `type` is a value that our code doesn't recognize. For `last_revoked_reason.type`, the fallback is different: an unrecognized value is handled as `other`.

*Handling refusals.*

| Status | Meaning on the status check | Our action |
| --- | --- | --- |
| `401` | Missing or invalid credential, or a federation rule without `workspace:developer` | Alert, then fix the token or rule |
| `403` | Caller isn't the operator service account of the app in `oauth_app_id`, or its token is limited to one session | Alert, then fix the caller or token |
| `503` | The check can be repeated | Retry with backoff |

*Sharing code with unlinking.* The `401` and `403` branches can be reused for the unlink endpoint, `POST /v1/user_profiles/{id}/unlink`, because the causes match. The `503` branch stays separate. An unlink that fails with `503` might have ended only part of the profile's connections, the records that tie a customer's Claude organization to the profile. Our recovery is one revocation request for every `connection_id` that we held before the failure.